Fetching Pricing and Cost Optimization, two current pages from Anthropic, is the gate for every number in a Claude API cost audit. Pricing supplies per-model rates and multipliers. Cost Optimization supplies current measured expectations along with the recommendation of which model to start from. Both are retrieved ahead of writing any dollar amount, multiplier or published figure, whether the destination is the audit report or the project's code. Rates or figures recalled from memory don't replace them for any Claude model.